`response.response` holds the final answer text of a query run through LlamaIndex's `SubQuestionQueryEngine`, the engine that answers multi-document questions by splitting them into sub-questions. The Claude Cookbook notebook "SubQuestionQueryEngine" (March 1, 2024), a Python notebook that sets Claude Opus 5.5 as its LLM, reads that attribute and renders it in Jupyter as an HTML paragraph with a 20px font:

```python
from IPython.display import HTML, display

response = await sub_question_query_engine.aquery("Compare the investments made by Uber and Lyft")
display(HTML(f'<p style="font-size:20px">{response.response}</p>'))
```